**Q: Say a household has a contribution landing soon, or an RMD coming up. Does the Claude for Financial Advisors rebalance review look at that before it pencils in sales?**

It is instructed to. The portfolio-rebalance-review skill in Anthropic's Claude for Financial Advisors plugin tells Claude to check pending cash flows before a sell appears in the draft rebalance plan. The cash flows it names are contributions, withdrawals and RMDs (required minimum distributions), so both of your examples are covered. The ordering is part of the rule: the check comes first, and a sell goes into the plan only after it. The resulting plan is still a draft for advisor review, and the skill never places an order.